**Worked example: a round that edits the harness**

A developer is using `/claude-api hillclimb` to raise the eval score of a Claude-powered app, and rounds are running unattended. The analyzer, the loop's sole subagent, proposes a change. In the main session the agent applies it and records it in `vN/change.*`, the change record in this round's directory. The usual sequence would continue with running the eval and regenerating `report.html` through the full or lite report builder.

This time the runner exits with code 2. The proposal touched a file listed in `_state.json.harness_paths`, which trips the eval scaffold's harness-integrity gate. The runner computes a hash over three things:

1. the runner itself,
2. any lockfile beside it or in the directory it is run from,
3. the files named in `_state.json.harness_paths`.

It compares the result with the hash last recorded by `--approve-harness`, and a mismatch produces exit code 2. An accidental edit to a listed file would have had the same effect as the analyzer's deliberate one.

Adding `--approve-harness` to the command would get the round moving, but the agent must not do that. The flag belongs to the user and is never passed from an unattended round. The run stays stopped until the developer has seen the diff and said OK, and the developer is the one who runs the approval.

Had the round instead changed a file missing from `harness_paths`, something inside `node_modules/`, or an interpreter or SDK version, the gate would have noticed nothing, since none of those are covered.